**A job queue that recycles the same tasks all weekend**

A library cataloging tool asks the Claude Messages API to tag donated books. Its Python worker puts any task that receives HTTP 429 back on the queue. One Monday the maintainer finds the same tasks have cycled for two days without a success.

The organization had reached its usage tier's monthly spend cap, and retrying that 429 fails until access resumes. On the Messages API, the cause is visible in the error body: `error.details.error_code` is `enforced_spend_limit_reached`. The worker can branch on it after parsing the JSON:

```python
def should_requeue(status, body):
    code = body["error"].get("details", {}).get("error_code")
    if status == 429 and code == "enforced_spend_limit_reached":
        return False  # park the task and alert a person
    return status == 429
```

A spend-cap 429 also arrives without a `retry-after` header. Other 429s, such as exceeding requests per minute, remain retryable.